A tooling engineer runs a Go job that posts a chat alert whenever a Claude plugin's content scan gives exposed credentials as its reason. The alerts have gone quiet, yet the job logs no failure of any kind.

His comparison string is out of date. With version 2.22.0 of the Anthropic Go SDK, released on 2026-12-14, the plugin field `content_scan.reason` became an enum, a fixed set of values. Those values changed from kebab-case, with hyphens, to snake_case, with underscores. For example, `credential-exposure` became `credential_exposure`.

Code that compares the old strings stops matching with no error, which explains the silence. He should search the job for every comparison against `content_scan.reason` and replace each hyphenated value with its snake_case form.